**Why Claude Code may send its own classifier requests in auto mode**

On some accounts, the classifier requests that Claude Code sends itself in auto mode are billed, so it helps to know when they can occur. Claude Code can fall back to them if the server says it doesn't review the session, or if a response finishes without any review results. Usually this traces to a gateway or proxy losing the review request or its results, or to server-side checks not yet existing for that credential, region, or platform. The fallback stands in for server-side classifier review.